**Open but paused: a workflow run state to check for**

A paused run is a dynamic workflow run in Claude Managed Agents (beta) that has stopped for now without ending, for instance after the client interrupted. It remains open, and its work remains undone. Unlike a running run, it doesn't keep the session in `running`, so the session can go idle around it. Any loop that breaks on `session.status_idle` without first confirming that no run is open risks leaving early.